The wrapper tool in step 4 of Anthropic's single-agent-loop-kit skill runs a subagent on behalf of the main agent and validates the reply in code before handing it over. It checks against the response schema, `templates/subagent_response.schema.json`: every field present, the right types, no extras. An empty reply is an error. A reply that does not fit the schema but says something is passed on marked low confidence, with a caveat that it was not checked. A malformed or empty result is never passed along as if it were an answer.